Security Guidance, the Claude marketplace plugin that warns about potentially unsafe code patterns when Claude edits files, scopes its warnings to the session. A user sees each warning only once per session. If the plugin has already shown its alert about `innerHTML`, for example, that same alert does not appear again in the same session.